`BetaOrganizationTunnel` is the object that the Claude Admin API's Archive Tunnel endpoint (beta, deprecated) returns to describe an MCP tunnel. It has seven fields: `type`, which is always `"tunnel"`, along with `id`, `archived_at`, `created_at`, `display_name`, `domain` and `workspace_id`. A 200 response looks like this:

```json
{
  "id": "tnl_01Hx9Kp2RtQvMn3sWbYdLcF8",
  "archived_at": "2024-11-01T23:59:27.427722Z",
  "created_at": "2024-10-30T23:58:27.427722Z",
  "display_name": "Production",
  "domain": "a1b2c3d4.tunnel.anthropic.com",
  "type": "tunnel",
  "workspace_id": "wrkspc_01AbCdEfGhJkLmNpQrStUvWx"
}
```